**Worked example: accounting for unexpected cache writes on the Claude API**

A research assistant uses prompt caching and the web search server tool. Its developer notices that `cache_creation_input_tokens`, the count of tokens written to cache on a request, is larger than her own `cache_control` markers would explain.

She starts with `usage.cache_creation`, which splits the written tokens by cache lifetime (TTL) into `ephemeral_5m_input_tokens` and `ephemeral_1h_input_tokens`. The extra tokens appear in the 5-minute field, and only on turns where a search ran. That matches how server tools behave: when a request already uses caching, a tool such as web search automatically adds a 5-minute cache write after its results. A write at an unmarked position of this kind is expected and is not an invalidator.

One larger write remains, on a turn where the user switched web search off. Toggling web search keeps the tools cache but invalidates the system and messages caches, as do toggling citations, changing `speed` and editing the system prompt. Rewriting those two tiers accounts for the spike.

To confirm that nothing else is wrong, she logs several consecutive request bodies taken with web search left on, and diffs neighbouring pairs. The first diff flags a difference mid-conversation, which turns out to be her `cache_control` marker sitting on a different block. She strips the markers, since a moving marker always differs and previously marked blocks still hit. Now each earlier prompt reappears byte-identical at the start of the next request, and only the appended turn differs. Had any divergence remained inside the overlap, the first one would have been the invalidation point.